The `aud` claim in a Claude Code self-hosted session token is an array, and your service must reject the token unless the array contains your environment ID. This check scopes the token to your environment and turns away tokens issued to other organizations. An environment ID has the form `ccpool_...`. You can find it in the environment's detail dialog on the **Cloud environments** admin page, and it also appears as the `ccr:pool_id` claim in any of that environment's session tokens. Self-hosted environments are in public beta on Team and Enterprise plans.